When a team wants to limit network access to the Claude models it runs through Microsoft Foundry, the thing to act on is the Foundry resource. That resource is the container in which Claude deployments (the model instances called through the API) are created, and it carries the security configuration. Placing it in a private network restricts access, and the Azure feature involved is Azure Virtual Network.